Skeptical of a result, a developer at a perfume-ingredients trading firm argues that Claude Fable 5.2 trailed on DeepResearch Bench II, a research-agent benchmark, only because Anthropic's search tool clipped its queries. The tool did cut any query over 120 characters at the last whole word, which affected 57% to 59% of Fable 5.2's searches.

Anthropic checked this on November 6 and 7, 2026, with three more runs each of Fable 5.2 and Claude Opus 5.5 in each of two sets: one cutting long queries, one refusing them. On the 43 tasks scored in both, Fable 5.2 at `high` effort was 0.9 points below Opus 5.5 with the cut (95% interval 1.0 above to 2.7 below) and 1.9 below with refusal (0.0 to 3.7). The 1.0-point difference (0.8 smaller to 2.8 larger) was not a measurable change.